On her first week at a new job, a junior developer is told to get the company's security scanning tool working on her laptop. She has never installed it, does not know how to log in to it, and would prefer not to configure it by hand.

The tool is endorctl, the Endor Labs CLI (command-line interface). If she uses Claude Code, the Endor Labs Agent Kit plugin from the Claude plugin marketplace takes over this work. The plugin automates three tasks for endorctl: installation, authentication, and configuration. After installing the plugin, she can start with this prompt in Claude Code:

```
set up endorctl
```

That prompt installs and configures the CLI. The plugin's listing gives the reason for the automation: it lets developers scan, prioritize, and fix security risks without leaving their coding environment.